Lukas reviews code, and before judging an app written entirely by an agent he wants a list of the routes it was supposed to deliver and the place where data shapes are defined.

The app is Canopy, the demo built by the agent in Anthropic's archived repository riv2025-long-horizon-coding-agent-demo. Canopy exposes a REST API via API Gateway and Lambda. According to the onboarding guide, the expected endpoints from `BUILD_PLAN.md`, the specification the agent implements, include:

```
POST /projects, GET /projects, GET /projects/{id}, PATCH /projects/{id}
POST /projects/{id}/issues, GET /projects/{id}/issues, PATCH /issues/{id}
POST /projects/{id}/sprints, PATCH /sprints/{id}
POST /issues/{id}/comments
```

These cover projects, issues, sprints and comments. All request and response types are defined as Zod schemas in the generated `shared/` package, so Lukas checks each handler against those schemas.